Someone who wants to view, keep or pass along a piece of generative art without setting up a server can do all three with one HTML file. Sending that file is enough to share the work, saving it lets any browser open it, and claude.ai shows it as an interactive artifact that starts running at once. This self-contained file is the viewer that Claude builds under the algorithmic-art skill from Anthropic's anthropics/skills repository.